**Beta** badges and **Beta tokens** tell a Claude Enterprise administrator whether the organization has access to MCP tunnels. Open the research preview tunnel's page in claude.ai under **Organization settings > Tunnels**. Seeing either one means access is in place. Seeing neither means the organization needs to request access from its Anthropic account team. The check is needed even when the tunnel is working, because a research preview tunnel keeps running while the access granted for the research preview does not carry over.